Zoom Video SDK cloud recording, which saves session recordings to Zoom's cloud storage, has three prerequisites according to the Windows example in the partner-built Zoom plugin in Anthropic's `knowledge-work-plugins` repository. The session must have cloud recording enabled. The user must have recording privileges, either by being the host or by having been granted permission. A valid Zoom account with cloud recording quota is also required.